**An MCP gateway with poll and webhook events but no push**

Receiving upstream events by polling or by webhook, without push delivery, is the combination that the MCP Extension Support Matrix records for Kody, one of its four platforms and gateways. Those are two of the three delivery modes in the Model Context Protocol (MCP) Events extension. A design that depends on push delivery of events is not covered by Kody's entry. The matrix is kept by the community, and it cautions that most Events implementations it lists follow the draft specification because they came before SEP-3415 was Final.